The estate-and-tax-brief skill in Anthropic's Claude for Financial Advisors plugin requires the brief file itself to carry a short standing note near the top, in plain English rather than legalese. The note says that the brief is a summary prepared to support the advisor's review, that it flags items to discuss with the household's estate attorney, and that it is not legal advice or a legal review of the plan. The skill also treats estate, beneficiary and meeting-note data as confidential, so the brief holds what the review needs and nothing more.